**Q: Can the Claude I talk to in a project use a different model from the threads doing the work? Where would I set that?**

These are two separate settings, both in the General section of **Project settings**. **Coordinator** sets the model for Claude in the project conversation, where you hand over tasks. **Threads** sets the model and the effort level for new threads, the sessions Claude starts to do each task.

General also holds **Name and icon**, which controls how the project appears in the sidebar, and **Project instructions**, the standing rules that every new thread receives. Open **Project settings** from the gear in the project header. Projects are in public beta on Pro, Max, Ultra, Team, and Enterprise plans.